**Which numbers must Default Attack Surface Reduction report?**

The completion checklist for this stage of the Claude Security plugin's attack-surface-analysis skill names three measurements of what the gates (patches that cut off unused, default-reachable code) would achieve. One is the lines of code that they would make unreachable, given both as an absolute figure and as a percentage of core, with "core" defined. Another is the entry points that they would close, out of the total. The third is axis movement per candidate, for example 0-click to 1-click or first-message to deep-session. The pin from the starting instructions, which every reachability claim is relative to, is recorded with the results.